**Q: Using the SDK helper for message threads with async tools. If the thread is lost mid-job, do I have to reformat my tool results for the replay?**

You don't. A Messages API message thread (beta header `message-threads-2026-08-12`) is best-effort, and a lost one is recovered by replaying the full conversation in a new thread. When the SDK's thread helper does that replay, it resends both kinds of async tool result as you sent them: a running result, given while the call is still going, and a late result, delivered in a later request. One case still needs your attention. If a call to the helper fails before a response starts, API errors included, the helper drops that call's messages and you must send them again.